**Memory store access: `read_only` and `read_write`**

A memory store in Claude Managed Agents (beta) holds saved text that later sessions read as trusted memory. It is attached as `read_write` by default, which lets the agent write to it. When the agent reads untrusted input, meaning text that someone outside your team can write, attach the store as `read_only` unless the agent must write. That keeps the agent from saving outside text for future sessions to trust.